On the roadmap of a contract-drafting platform that runs on the Claude API sits a new line: offer Enterprise Frontier Safeguards (EFS) to business clients. An engineer files it as a pure coding task and starts estimating story points.

The ticket is missing a step that isn't code. Offering Enterprise Frontier Safeguards to end customers involves accepting the EFS terms, so the plan needs someone at the company to accept them. The end customers here are the business clients, who use Claude through the platform and whose requests arrive under the platform's organization. Offering EFS is one of the paths within user profiles on Claude Platform, the feature that lets Anthropic tell each end customer's API traffic apart from the organization's own usage and from other end customers' traffic.